**`/chat/spaces` and `/chat/spaces/{spaceId}`**

`/chat/spaces` is the Zoom Team Chat API path for shared spaces as a collection, where GET lists them and POST creates one. The path `/chat/spaces/{spaceId}` addresses a single space: GET retrieves it, PATCH updates its settings and DELETE deletes it. Operation IDs from the Zoom plugin's Team Chat reference appear next to each call.

```
GET    /chat/spaces            listSharedSpaces
POST   /chat/spaces            createSpace
GET    /chat/spaces/{spaceId}  getASharedSpace
PATCH  /chat/spaces/{spaceId}  updateSharedSpaceSettings
DELETE /chat/spaces/{spaceId}  deleteSpace
```